**Putting together an onboarding doc on Claude Fable and Claude Mythos. How many announcement pages do I link?**

Two, one per generation, and each also covers the matching Claude Mythos model.

| Models | URL | Contents |
| --- | --- | --- |
| Claude Fable 5 and Claude Mythos 5 | `https://platform.claude.com/docs/en/about-claude/models/introducing-claude-fable-5.md` | Capabilities, API changes and availability stages |
| Claude Fable 5.2 and Claude Mythos 5.2 | `https://platform.claude.com/docs/en/models/fable-5-2/whats-new-fable-5-2.md` | Capabilities, API changes and availability |

The titles are "Introducing Claude Fable 5" and "What's New in Claude Fable 5.2". Neither title mentions Mythos, so label each link with both model names. Copy the URLs exactly, because the paths differ: the first is under `about-claude/models`, the second under `models/fable-5-2`.